An operations lead at a marketing agency keeps an inventory of what each add-on in Claude can do, and she needs a count and a naming pattern for the video clipping one. The marketplace listing for the OpusClip plugin, which turns long videos into short clips inside Claude, shows 24 tools. A tool here is a named action that the plugin makes available. Each name starts with the prefix `opusclip_`, so she can identify all of them in her inventory by that string. The first three on the list are:

```
opusclip_whoami
opusclip_get_usage
opusclip_list_brand_templates
```

The listing gives these names without individual descriptions. The remaining 21 have names that refer to projects, uploads, clips, transcripts, editing, censoring, collections and social posting.